The command-development skill in Anthropic's plugin-dev toolkit opens its slash command workflow with two steps of three tasks each. "Design command" covers defining purpose and scope, determining the required arguments, and identifying the tools needed. "Create file" covers choosing an appropriate location, creating a `.md` file that carries the command's name, and writing a basic prompt for the Claude Code command.